In Claude Managed Agents, an `agent.md` file defines an agent as a markdown document with YAML frontmatter. The Field monitor quickstart's frontmatter holds `name`, `description`, `model`, `mcp_servers`, `tools` and `metadata`, and the markdown body underneath carries the agent's instructions. An excerpt showing only some of the keys:

```markdown
---
name: Field monitor
model:
  id: claude-opus-5-6
  effort: low
metadata:
  template: field-monitor
---

You track a fast-moving technical field.
```